Claude Haiku 5.5 can cache prompts from 512 tokens upward, its minimum cacheable prompt length, whereas Claude Haiku 4.5 requires 4,096 tokens. The gap showed up in Anthropic's October 7, 2026 test of 79 scripted tasks run as Claude Managed Agents sessions. Claude Haiku 4.5 did not cache 80% of its requests there, and each uncached request had a prompt of about 4,100 tokens or fewer, which is around or under that model's threshold.